**A reviewer is uneasy about the `*.relay.anthropic.com` entry in our egress policy. Is the wildcard mandatory for a Claude Enterprise MCP tunnel?**

No, it's optional. The tunnel client (`tunnel-client`) can be allowed by its two exact hostnames instead:

```
elm.relay.anthropic.com
maple.relay.anthropic.com
```

What the wildcard buys you is freedom from a firewall change when a hostname is added under it. With exact names, you would update the rule at that point, and Anthropic gives notice before it adds a hostname. Whichever form you pick, it covers only the tunnel client's 443 TCP connections; the setup component's destination, `api.anthropic.com`, falls outside that wildcard and needs its own entry.